**My error handler itself crashes when the network is down**

*Anthropic TypeScript SDK. I call `err.headers.get("retry-after")` in my catch block. Fine on 429s, blows up when I'm offline.*

An `Anthropic.APIError` carries the response's status in `err.status` and the response's headers in `err.headers`. The SDK also throws a subclass of `APIError` when it can't connect, and with no response both properties are `undefined`. Read the header with optional chaining:

```typescript
import Anthropic from "@anthropic-ai/sdk";

const client = new Anthropic();

try {
  await client.messages.create({
    max_tokens: 1024,
    messages: [{ role: "user", content: "Hello, Claude" }],
    model: "claude-opus-5-6"
  });
} catch (err) {
  if (err instanceof Anthropic.APIError) {
    console.log(err.status, err.headers?.get("retry-after"));
  } else {
    throw err;
  }
}
```

Any logic that compares `err.status` to a number should allow for `undefined` too.